**Briefing: MCP tasks in Claude Code**

Anthropic's changelog entry of Nov 6, 2026 introduced MCP tasks in Claude Code as a public beta. The change concerns what happens when Claude calls a tool on an MCP server, a server whose tools Claude Code can call, and that call takes a long time to finish.

The mechanism depends on how the server handles the call. An MCP server can run a tool call as a task. When it does, Claude Code sends that task to the background immediately. Claude carries on with other work in the session, and the result is returned to Claude once the job ends.

In practice, a slow job on the server no longer holds up the session. Anthropic gave a report export and a build as examples of such long jobs. With MCP tasks, either one can run on the server while Claude continues working.

Availability at the time of the announcement was limited, and three conditions applied together:

- The session had to be in the Claude Code terminal. VS Code and the desktop app did not have MCP tasks yet.
- The MCP server had to support tasks.
- That server had to be connected on protocol revision 2026-07-28.